Conflicting results in user research are worth attention, since they may point to distinct user segments or contexts. Agreement carries weight as well: support from multiple sources and methods makes a finding much stronger than support from just one. Both views come from the guidance on triangulation (combining data sources to strengthen findings) in the synthesize-research skill, which Anthropic includes in its product-management plugin in the anthropics/knowledge-work-plugins repository.